From one blog post a month to one a day: that was the shift in publishing frequency that a go-to-market AI platform built on Claude said it was seeing among its customers. The observation was quoted in an Anthropic case study about how marketing teams sped up content creation. It came from Chris Lu, who co-founded the platform, Copy.ai.